A freelance web developer inherits a delivery company's fleet report. Whenever a dispatcher picks a different depot, the script throws away the whole page content and builds it again, and several charts each refresh separately. He wants a better pattern.

Two recommendations in the build-dashboard skill, part of the data plugin in Anthropic's knowledge-work-plugins repository, address this. Both appear among its guidelines for DOM performance, the DOM being the structure of elements that makes up the page in the browser.

First, the skill recommends `requestAnimationFrame` for coordinated chart updates. Second, it says to avoid rebuilding the entire DOM when a filter changes and to update only the elements that changed.

Applied to the fleet report, choosing a depot would alter just the numbers, charts and table rows affected by that choice, and the chart updates would be coordinated through `requestAnimationFrame`.